Nobody left at a small crossword-puzzle company remembers how its Claude access was configured, because a former contractor set it up through a cloud platform. The clue generator has run on Claude Opus 5.5 without anyone looking at how long request data is kept. Now a developer wants to switch to Claude Opus 5.6.

That setting matters for the new model. Claude Opus 5.6 requires 30-day data retention, a condition that Claude Opus 5.5 doesn't have. The one exemption is for organizations eligible to use Claude Opus 5.6 with zero data retention (ZDR).

Because the company uses a cloud platform, the developer should check whether retention needs to be turned on, and do so before changing the model. The same check applies to any organization on Legacy ZDR. On the Claude API, a Claude Opus 5.6 request that misses the requirement returns a 400 error.